A data platform architect is sketching a design and cannot decide between a single assistant that sees the whole warehouse and several narrower ones for sales, support and operations. According to Anthropic's data team, the choice rests on a tension. Analytics agents are often significantly more performant the more context they have; however, broad data access cuts against most companies' governance posture. The team therefore suggests asking what the company's comfort is around access controls and internal data privacy, because the answer determines whether it builds one agent or many scoped ones. This is one of five questions that the article "How Anthropic enables self-service data analytics with Claude" (June 3, 2026) recommends aligning on with the organization, so the architect should raise it before fixing the design.